**The composition review on the MCP roadmap**

The composition review is a deliverable planned in the Model Context Protocol (MCP) roadmap, updated 2026-11-16. The Tasks & Events and Transports Working Groups carry it out with the Agents Interest Group. Its aim is for primitives in the making, such as Tasks and Triggers, to compose cleanly with each other and fit concrete use cases. The concern behind it is that Tasks, `subscriptions/listen` and progress notifications are spread across multiple Working Groups and might not share a lifecycle, a cancellation model or an error surface. Roadmap items may shift or be deferred.